**What claude.googleapis.com does with a request**

`claude.googleapis.com` accepts API requests for Claude Models on Google Cloud (Anthropic managed) and passes them on to Anthropic. It is a Google Cloud gateway, so the connection from your network ends at the cloud provider's endpoint. Anthropic's inbound IP addresses, the ranges networks use to reach the Claude API directly, therefore don't apply to these API requests.